**Scoping the integration work here. How many adapters do I write for the Claude for commerce shopping agent, and does one of them have to take payments?**

You implement a single backend interface, and none of it takes payments. The shopping agent in Claude for commerce, the open-source blueprint for commerce agents on Claude, lives inside your app and reaches your systems through that one interface. You build it over six kinds of services: catalog, cart, preferences, order, policy, and fulfillment. No method on the interface places an order or moves money. The order service being on that list doesn't change this: the agent answers questions from your order system, and for a purchase it fills the cart and hands off to your checkout.